A vice president of sales has tried a brand-writing plugin on her own emails and would now like the same rules applied across all of her reps at once. She asks whether the plugin supports that. For Tribe AI's Brand Voice plugin for Claude Cowork, the README states the limit directly: "Brand Voice currently works at the individual level — team-wide enforcement is coming soon." Enforcement here means writing content against the brand guidelines with `/brand-voice:enforce-voice`. As the README describes it, she can use that for her own work now, while enforcement across a whole team is announced as a future addition and is not yet part of the plugin.